**How to set up a C++/CLI wrapper around a native library**

A C++/CLI wrapper lets C# code use a native C++ library. The UI Integration Guide for Zoom Video SDK Windows, shipped with the partner-built Zoom plugin in Anthropic's knowledge-work-plugins repository, gives a checklist that it intends for any native C++ library, not only Zoom's.

1. Create a C++/CLI Class Library project and enable `/clr`.
2. Put native includes in `.cpp` files only. In `.h` headers, use `void*`.
3. Give the wrapper both a destructor (`~`) and a finalizer (`!`).
4. In native handler classes, hold the managed wrapper in a `gcroot<T^>`, a reference that is safe from the garbage collector, so that callbacks can reach it.
5. Convert strings with `marshal_as<std::wstring>` or `gcnew String()`.
6. Use `pin_ptr` for arrays going from managed to native code, and `Marshal::Copy` for the opposite direction.
7. Write down which thread each callback fires on.
8. Delete native objects in the reverse of the order in which they were created.
9. Expose callbacks as C# events and document their threading requirements.

Step 6 looks like this in the guide's samples:

```cpp
// managed to native
pin_ptr<Byte> pinned = &data[0];

// native to managed
Marshal::Copy(IntPtr(buffer), result, 0, length);
```

Two errors can stop the build. `C3767: candidate function not accessible` appears when native types are exposed in the public API, and the guide's remedy is `void*`, as in step 2, or wrapping the type in a managed class. `LNK2020: unresolved token` points to a missing native .lib, which has to be added under Linker → Input → Additional Dependencies.